**What changes when a Claude file deletion moves to another platform**

Moving a file-deletion curl command between platforms means changing the base URL and the way the request authenticates. The direct API at `api.anthropic.com` takes an API key as a bearer token, Claude Platform on AWS uses SigV4 signing, Google Cloud (Anthropic managed) takes a gcloud access token, and Microsoft Foundry reads an `api-key` header. Three parts carry over unchanged: the `-X DELETE` flag, the `/v1/files/$FILE_ID` ending of the URL, and `anthropic-version: 2026-10-21`. On all four, the call is the Claude API's Delete File endpoint.